A product manager has spent the morning in a long Slack thread with Claude, drafting a launch plan. At noon a client joins the channel as its first guest and replies in the thread, only to get a notice that Claude doesn't respond in channels that include guests.

The channel uses Claude Tag's **Channel only** value for **How should Claude work in channels with guests**, effective on the **New** Claude Tag version. A conversation that began before the first guest arrived doesn't keep its full access. The next message from a workspace member in that thread starts the conversation over with channel-only access, the reduced access Claude has while a guest is present. A guest who writes there before any member does gets the same notice as under **Restrict**.

The product manager needs to post in the thread herself to start it over.